**A pairing session: submitting and watching a batch of quiz questions in C#**

Mara and Dev were building a trivia generator on the Message Batches API with the Anthropic C# SDK. Dev had typed the submission, using an `AnthropicClient` named `client`.

```csharp
var batch = await client.Messages.Batches.Create(new BatchCreateParams
{
    Requests =
    [
        new()
        {
            CustomID = "astronomy-1",
            Params = new()
            {
                Model = "claude-opus-5-6",
                MaxTokens = 1024,
                Messages = [new UserMessageParam { Content = "Write a trivia question about Saturn." }],
            },
        },
    ],
});
```

"Walk me through the nesting," Mara said.

"`Create` receives `BatchCreateParams`, and `Requests` inside it holds the batch's requests," Dev answered. "One request is a `CustomID` plus a `Params` object. The model, the token limit and the messages all go in `Params`."

"And how do we know it's finished?"

"`batch.ProcessingStatus` equals `"ended"` at that point." Dev drafted a loop that waited and tested the property again.

Mara spotted the gap. "Nothing in there fetches a newer state. `Retrieve` does that, given `batch.ID`, and we have to assign what it returns." They rewrote the loop with a 60-second pause between checks:

```csharp
while (batch.ProcessingStatus != "ended")
{
    await Task.Delay(TimeSpan.FromSeconds(60));
    batch = await client.Messages.Batches.Retrieve(batch.ID);
}
```

"Below the closing brace we read the results," Dev said. He asked whether the fifth result would belong to the fifth question once they added more topics.

"We can't count on that," Mara replied. "`ResultsStreaming` can return them in any order. We'll look at `item.CustomID`, and a value of `"astronomy-1"` means that the result is for the Saturn request."